Priya maintains a booking app and wants help adding a feature without an assistant rushing straight into code. She would like something that studies her project first and thinks about design. The `/feature-dev` command from the Feature Development Plugin, in the GitHub repository anthropics/claude-plugins-official, is built for this. Its file, `plugins/feature-dev/commands/feature-dev.md`, describes it as "Guided feature development with codebase understanding and architecture focus."

The command accepts one optional argument, a description of the feature. Whatever Priya types after the command name is placed into the prompt through `$ARGUMENTS`, on the line `Initial request: $ARGUMENTS`. She can supply a description:

```bash
/feature-dev Add user authentication with OAuth
```

She can also run it with no argument:

```bash
/feature-dev
```